Six tools become available to an AI agent that connects to spArxx.io for blockchain timestamping. Three of their names begin with `get_`: `get_balance`, `get_evidence` and `get_pricing`. The other three are `create_timestamp`, `list_evidence` and `verify_certificate`. Together they make up the full tool list shown for the spArxx.io connector in the Claude marketplace.